**Review notes: a nonprofit's answers in a Claude.ai workflow planning template**

A staff member filled out a workflow improvement template, a questionnaire artifact that Claude created in Claude.ai, and a colleague reviewed the draft before it went back to Claude for solution design.

**Draft answer on the process: "Monthly reports."**
This says nothing about scale. State frequency and volume so that Claude can size the solution correctly. Suggested rewrite: "15-page donor report, created by 5th of each month, typically takes development director 8 hours, uses data from 3 different spreadsheets."

**Draft answer on the pain point: "Takes forever."**
Claude has no specific inefficiency to address here. Be honest about what is broken, without self-censoring. Suggested rewrite: "requires manually copying 200 donor records from Salesforce into Excel, then reformatting each one." More candor about pain points leads to a better solution.

**Missing: every problem other than time.**
The draft treats speed as the only issue. Four more questions deserve answers:

- Where does quality suffer? For example, "errors creep in during manual data entry."
- Where is knowledge trapped? For example, "only Sarah knows how to do this."
- Where does scaling fail? For example, "works for 50 clients but breaks at 100."
- Where does stress peak? For example, "always a rush right before board meetings."

**Missing: samples.**
Nothing is attached or referenced. Mention an anonymized past report, the template now in use, or example data in the answers, and upload those files with the completed template. Real artifacts give Claude a better basis for design than descriptions alone.